**Decision guide: which tool class does my Claude request need in C#?**

Start from what the request has to do, then read off the class and the client path in the Anthropic C# SDK. "Non-beta" means `client.Messages.*` with `Anthropic.Models.Messages` types, and "beta" means `client.Beta.Messages.*` with `Anthropic.Models.Beta.Messages` types.

*Does Claude need web search?* The feature is non-beta, and the class depends on the model and the platform.

- On Claude 4.6 and later models, Fable and Mythos included, add `new ToolUnion(new WebSearchTool20260318())`. This variant has dynamic filtering.
- On an older model, choose `WebSearchTool20250305()`.
- On Vertex, or on a Foundry deployment hosted on Azure, also choose `WebSearchTool20250305()`.

*Does the request need tool search?* Stay on the non-beta path and use the regex class. Its `Type` property must be assigned explicitly:

```csharp
new ToolUnion(new ToolSearchToolRegex20251119
{
    Type = ToolSearchToolRegex20251119Type.ToolSearchToolRegex20251119
})
```

*Does the design call for programmatic tool calling?* That is non-beta too. The building blocks are `CodeExecutionTool20260120`, `ToolResultBlockParam` and `ContentBlockParam`. The SDK contains a second code execution class, `CodeExecutionTool20260521`, which is the one paired with Agent Skills, so check the date suffix before copying a line from a Skills example.

*Does the request need the advisor tool?* This is the only branch in the guide that changes the client path. The class is `BetaAdvisorTool20260301`, and the call is made through `client.Beta.Messages.*`. The `MessageCreateParams` for that call comes from `Anthropic.Models.Beta.Messages`, since a type of the same name also exists in the non-beta namespace.